Writing deployment manifests for an event-seating planner, a developer has two services and two leftover settings. One service executes the agent's tools, the other receives incoming notifications over HTTP. The settings are an alternative API address and a key for checking those notifications.

For self-hosted Claude Managed Agents (beta, header `managed-agents-2026-04-01`), each setting has a distinct home.

`ANTHROPIC_BASE_URL` overrides the default API endpoint. It is optional and is set on the worker host, the machine running the worker that serves the environment's queue. If the planner needs no override, the developer leaves it out.

```bash
export ANTHROPIC_BASE_URL="<api-endpoint>"
```

`ANTHROPIC_WEBHOOK_SIGNING_KEY` verifies incoming webhook payloads, and it is set on the webhook handler host, which here is the notification service.

```bash
export ANTHROPIC_WEBHOOK_SIGNING_KEY="<signing-key>"
```

The developer sets both variables; neither one comes from the poller.